Connector settings in claude.ai are where the tool-call test of a Claude Enterprise MCP tunnel begins. The test becomes available when the MCP server has a connector, and it is done with a member of your organization. That member finds the connector in their settings, clicks **Connect** to sign in, and then asks Claude to use one of the connector's tools. Research preview tunnels need release 3.0.0 or later for this procedure.